An event-catering company's coding agent on Claude Fable 5.1 needs a note that applies to the next step only and then stops being visible to the model. The developer's first idea is to insert the note before a request and strip it out afterward.

The Claude API can handle the expiry itself with a turn-scoped system message. It is an entry in `messages` whose role is `system` and whose `clear_at` field is `"next_user_message"`. As soon as a later user message exists in the conversation, the API clears it. In Python the entry looks like this, where `note` holds the text:

```python
messages.append(
    {"role": "system", "content": note, "clear_at": "next_user_message"}
)
```

Turn-scoped system messages are a beta feature, so requests must carry the header `mid-conversation-system-clear-at-2026-08-21`. Leave cleared entries in the array, because removing one edits earlier turns and invalidates the thinking blocks after it.